The Template Creation Guide in the legal-response skill of Anthropic's Legal Productivity Plugin gives five instructions for its fourth step, Draft the Template. Write in clear, professional language. Avoid unnecessary legal jargon for business audiences. Include all legally required elements. Add placeholders for all variable content, meaning the details that change with each use. Finally, include a subject line template if the template is meant for email use.